`FAQPage` schema, the markup that labels content as frequently asked questions, belongs on a question page because that content really is a FAQ. Before the markup, each entry should open with the brief answer and only then add detail. An entry headed "How much does an AC tune-up cost?" starts with "USD 89 for a standard residential system." and goes on to what the visit covers and how long it takes. This approach comes from content_rewrite.md in the seo-ai-visibility skill of Anthropic's small-business plugin.